Tired of approving test runs in each of his dozen projects, Wei put an approval in `~/.claude/settings.local.json`, reasoning that a file under his home directory must be global. Claude Code still prompts him in every project.

That file is local scope. Claude Code reads `~/.claude/settings.local.json` only in sessions started in the home directory itself, not in every project.

Permission rules meant for all projects belong in user settings. Wei moves the rule to `~/.claude/settings.json`:

```json
{
  "permissions": {
    "allow": ["Bash(npm test *)"]
  }
}
```

If he has set `CLAUDE_CONFIG_DIR`, the user settings file is `$CLAUDE_CONFIG_DIR/settings.json` instead. The rule now applies across his projects, with one limit: a project whose settings deny the same command still blocks it, because Claude Code evaluates deny rules from any scope before allow rules.